The Claude sign-in button on your login page should be visible to everyone before you request review for sign-up from your connector, a feature of the signing in with Claude beta. People who create an account through Claude's **Continue with Claude** dialog box need that button when they sign in again.